**A last-second thought stops the handoff**

Ingrid, a graduate student cleaning survey data with Claude Code, presses `←` to let the conversation carry on without her. While it waits to move, she remembers one more instruction and starts typing. The switch never happens, and this message appears:

```text
Backgrounding cancelled — you have unsent text in the input. Send it or clear it, then press ← again.
```

Backgrounding turns a conversation into a background session listed in agent view, the research-preview screen for sessions that run with no terminal attached. Claude Code v2.1.219 made typing into the input, during the wait to background a session, cancel the switch so that a typed draft wasn't lost. Ingrid has two ways forward: send the instruction or clear the input. After either one, she presses `←` again to background the session.